Priya is finishing a setup conversation with a study assistant and wonders whether a slip she made early on will be saved into her profile for good. She is using the law-student plugin from Anthropic's claude-for-legal repository, and its cold-start-interview skill, the interview that builds a student's practice profile, has a step for this. Before the plugin config is written, the skill tells Claude to re-read every captured answer in order. That pass is meant to catch three kinds of problem. The first is contradictions between answers. The second is drifted specifics, meaning details such as dates or class abbreviations that changed from one part of the interview to another. The third is skipped gaps worth naming, such as a class with no exam format recorded. Writing the config comes after the re-read.